**Keeping delegated work from inflating the estimate**

Chloe leads a small team whose market-research agent splits questions among helper agents. Most runs are cheap, but a broad question occasionally fans out and the estimated cost jumps. Her stopgap is a line in the prompt asking the agent to delegate less.

The Claude Agent SDK offers limits for this. Helper agents are subagents, and their requests count toward the result message's `total_cost_usd` alongside the top-level loop. To bound how much subagents can add to that total, Chloe sets the depth, concurrency, and spend limits on the query.

To check the effect, she compares `total_cost_usd` and `modelUsage` (`model_usage` in Python) across runs, since both include subagent requests. The `usage` field won't show the difference, because it counts only the top-level agent loop. The cost figures are client-side estimates for approximate budgeting.